Will the existing event history disappear if someone switches the Compliance API off? It won't. Imagine an organization that records activity through March, turns the Compliance API off during April, and turns it on again in May. The March events are still there, and recording picks up again in May. April activity that went unrecorded cannot be brought back. Turning off the Compliance API deletes none of the events already captured.